Computer use, where Claude operates desktop software through the Messages API by viewing screenshots, grows more expensive as a task goes on. Every screenshot stays in the conversation, so each step costs more than the one before. It is meant for software with no direct interface. When the software has an API, a command line or an MCP server (a service that offers its functions to Claude as tools), use that instead.